**Which span represents a Messages request**

Every `POST /v1/messages` request that the Claude API authenticates gets exactly one `SERVER` span from the API, including requests that end up served by a fallback model. In the application, the Anthropic SDK records a `CLIENT` span for each Messages request, and streaming makes no difference to that. Both OpenTelemetry spans share a name, `anthropic.messages.create`, so the span kind shows which side emitted it.